**Incident review (illustrative): a missing schema in a C# migration job**

**Setup.** A C# service ran Claude Opus 5.6 through a migration touching many source files. Its requests enabled the memory tool and tool result clearing (`clear_tool_uses_20250919`), a context editing strategy in beta under `context-management-2025-06-27` that removes old tool results from the prompt. The pairing suited the job: it would outgrow the context window, and Claude could store details from tool results in memory files, such as a summary of completed changes, and read them back after clearing.

**What happened.** A custom tool named `get_schema` returned column definitions early in the run. Those results were later cleared, the memory files held no copy, and the remaining edits needed the definitions.

**Contributing factor.** The team had counted on two prompts to save. The first comes from the memory tool, which tells Claude to save its progress as it works. The second is a warning from the API, sent as the context nears the clearing threshold, telling Claude to save important information. Claude Opus 5.6 and Claude Sonnet 5.6 are exceptions: the API doesn't send them that warning. Nobody had tested whether Claude saved the schema in time.

**Fix.** The team added `get_schema` to the strategy's list of excluded tools. The option is `ExcludeTools` in C# and Go, `excludeTools` in Java and PHP, and `exclude_tools` otherwise. Results from a listed tool are never cleared.

**Accepted cost.** Every `get_schema` result now stays in the prompt and keeps taking up context for the rest of the run.

**Follow-up.** The test suite gained a run long enough to trigger clearing on Claude Opus 5.6, with a check that the needed details were saved beforehand.